`allowedProviders`, set in a computer's managed settings without the value `"anthropic"`, limits one way around the Enterprise Admin Console settings in Claude Code. Because the sign-in keys are checked on the developer's own computer, a developer who changes how Claude Code starts can run sessions on the Anthropic API under another login, without the organization's settings. Leaving `"anthropic"` out is suitable only if developers don't need direct access to the Anthropic API. If they do, only controls outside Claude Code limit the bypass.